Someone working in Claude who wants a live website with its own link can look to the Websites category of the Claude marketplace. One plugin there says it delivers such a site in seconds without leaving Claude, starting from either a description of the user's business or a page pasted from the chat. That plugin is WeInc, and publishing the page online is the job its listing claims for it.